A graduate student tests several model settings on 20 tasks, averages his trials, and finds one setting ahead by 3 percentage points. Before he declares a winner, he needs to know whether that gap means anything. The eval-audit-and-sweep skill, part of Anthropic's "Picking the Right Model" Code with Claude workshop, says to always state the noise floor alongside the headline result of a sweep, its term for running one eval across models and inference parameters. Its example is exactly his size: at n=20, a single task is 5 percentage points of pass rate, so differences smaller than that are usually not meaningful. His 3-point lead falls under that threshold. The skill has Claude put the noise floor next to the one- or two-sentence recommendation that closes the sweep.